**I've been treating the wait tool as "always block until something happens." A colleague says that's wrong. Who's right?**

Your colleague. With async tools on the Claude Messages API, slow calls run in the background and Claude can call the `wait` tool. Holding that call means leaving it unanswered for a while. Anthropic's async tool loop tutorial holds it only when two conditions are true together: the response calls nothing except `wait`, and a background call is still running.

In the other cases the loop replies at once. A lone `wait` with nothing running is answered right away. A response that calls `wait` plus another tool, such as the tutorial's `run_tests`, has every call answered right away too, because a hold would delay that other tool's first result.